Aisha runs corporate training and wants her company's Windows app to split a large Zoom class into small discussion groups. Her developer needs to know where that feature lives.

In the Zoom Windows Meeting SDK, breakout rooms belong to `IMeetingBOController`, a cross-platform controller under `IMeetingService`, obtained with `GetMeetingBOController()`. This comes from the navigation guide in the partner-built Zoom plugin in Anthropic's knowledge-work-plugins repository, which describes the SDK as a tree of singletons that are traversed, not constructed.

The breakout controller has five Level 3 helpers: `IBOCreator`, `IBOAdmin`, `IBOAssistant`, `IBOAttendee` and `IBOData`. Creating the rooms, which is what Aisha asked for, follows `IMeetingService` → `IMeetingBOController` → `IBOCreator`. Of the five, only `IBOCreator` goes one level further, to `IBatchCreateBOHelper`; the other four are leaves with nothing beneath them.